# Controlling what Claude Code puts in Claude's context

Claude Code adds material to Claude's context before and during a session: memory files, workflow instructions, browser guidance and the contents of files you mention. Four environment variables each remove one kind of material, and each one is switched on with the value `1`.

**Memory files.** `CLAUDE_CODE_DISABLE_CLAUDE_MDS` keeps every CLAUDE.md memory file out of context. The block covers user files, project files and auto memory files alike.

**Git guidance.** `CLAUDE_CODE_DISABLE_GIT_INSTRUCTIONS` removes the built-in instructions for commit and PR workflows, along with the git status snapshot. It suits people who have written their own git workflow skills. The `includeGitInstructions` setting governs the same material, and the variable takes precedence over that setting when it is set.

**Browser guidance.** `CLAUDE_CODE_DISABLE_CFC_PROMPT` leaves out the Chrome section of the system prompt and the `/claude-in-chrome` bundled skill, while the Claude in Chrome browser tools stay available. It exists for hosts that embed Claude Code and provide browser guidance of their own, and it needs Claude Code v2.1.257 or later. In VS Code, the extension at v2.1.314 or later also keeps the Claude in Chrome instructions out of a session's messages.

**Mentioned files.** An `@` mention names a file or directory in a prompt, and Claude Code normally expands it. With `CLAUDE_CODE_DISABLE_FILE_MENTIONS` set, the expansion stops. Claude receives the mentioned paths and a note telling it to read them with its file tools. This variable needs v2.1.299 or later, and Claude Code ignores it in project and local settings.

On macOS, Linux or WSL, this launch drops memory files and git guidance for one terminal session:

```bash
export CLAUDE_CODE_DISABLE_CLAUDE_MDS=1
export CLAUDE_CODE_DISABLE_GIT_INSTRUCTIONS=1
claude
```